**Q: I want dropped connections noticed fast, so I plan to send keep-alive pings every second from my Zoom RTMS bot. That's fine, isn't it?**

No, one second is below the floor. The RTMS (Real-Time Media Streams) bot example in the partner-built Zoom plugin for Claude (anthropics/knowledge-work-plugins) recommends a keep-alive interval of 3s-30s and gives 3s as the minimum per Zoom's docs. The setting is `keepalive_interval_ms`, with a default of 5000, and the example's config loader enforces the floor:

```javascript
Math.max(parseInt(process.env.RTMS_KEEPALIVE_INTERVAL_MS) || 5000, 3000)
```

The same example recommends ranges for the other retry settings too: 3-10 connection attempts, a connection retry delay of 2s-15s, 2-5 reconnect attempts, and a reconnect base delay of 1s-5s.